**Review: proxy rule for Claude Tenant Restrictions**

Tenant Restrictions (Enterprise plans and Console organizations) block Claude organizations that are not named in a header injected by the corporate proxy. The company in this review is setting up Centralized Management. The draft rule reads:

```
Rule: Claude Tenant Restriction
Application: claude.ai, api.anthropic.com
Action: Inject Header
Header Name: anthropic-allowed-org-ids
Header Value: <org-uuid>
```

**Comment 1: domains.** Two are missing. The rule should inject the header on claude.ai, api.anthropic.com, claude.com and anthropic.com.

**Comment 2: TLS.** The draft says nothing about TLS inspection, which is required.

**Comment 3: parent organization.** An organization that uses or is setting up Centralized Management also adds its parent organization ID to the header. In Claude that ID is under Organization settings > Organization and access, and in Console it is under Settings > Organization.

**Comment 4: overwrite behavior.** Please confirm that the proxy overwrites the header. If it appends a duplicate and the same header name appears twice on one request, the request fails with a 400 status and "Multiple anthropic-allowed-org-ids headers".

**Comment 5: growth.** Should the list become too long for one line on this proxy, append `;n=K` to the base header, where K is the total number of header lines, and move the remaining UUIDs into `anthropic-allowed-org-ids1` through `anthropic-allowed-org-ids{K-1}`. The ceiling is 10 lines and 500 UUIDs overall.

Revised rule:

```
Rule: Claude Tenant Restriction
Application: claude.ai, api.anthropic.com, claude.com, anthropic.com
Action: Inject Header
Header Name: anthropic-allowed-org-ids
Header Value: <org-uuid>,<parent-org-uuid>
TLS Inspection: Required
```